**Q: Half our engineers use Claude Code inside VS Code, and our platform team wants to route traffic through a gateway or Amazon Bedrock. Does Anthropic's BAA still apply to those setups?**

Those setups work, but they fall outside Anthropic's Business Associate Agreement (BAA). All of the following are available but not covered:

- The Claude Code extensions for VS Code and JetBrains
- Claude Code through an LLM gateway or a custom base URL
- Claude Code through Amazon Bedrock, Google Cloud's Agent Platform or Microsoft Foundry

Microsoft Foundry needs care here. The Claude API through Microsoft Foundry is eligible under the BAA with the HIPAA configuration enabled, but Claude Code through Foundry is not covered.